**Q: My readings are a time series per sample. Am I right that the only way to flatten that from ASM is one row per time point?**

That is one of three options. The flattening guide of the instrument-data-to-allotrope skill, in Anthropic's Bio-Research plugin, calls time series and spectra "data cubes" and says they need special handling when ASM JSON is converted to CSV.

Option 1 expands to rows, so each point becomes a row:

```csv
sample_id,time_seconds,absorbance
Sample_A,0,0.100
Sample_A,60,0.125
Sample_A,120,0.150
```

Option 2 is wide format, with measurements as columns:

```csv
sample_id,abs_0s,abs_60s,abs_120s
Sample_A,0.100,0.125,0.150
```

Option 3 keeps a JSON array in a single cell, which only some systems support:

```csv
sample_id,absorbance_timeseries
Sample_A,"[0.100,0.125,0.150]"
```